`code-quality` is a sample Claude Code plugin that appears in the "Standard Plugin Example" of the plugin-structure skill. That skill belongs to the plugin-dev plugin in the GitHub repository anthropics/claude-plugins-official, and the example file is `examples/standard-plugin.md`. It is introduced as "A well-structured plugin with commands, agents, and skills." The file gives the plugin's directory layout and then the contents of files such as its manifest, its commands and its agents.